When work on a client matter ends, Anthropic's ai-governance-legal plugin (in the claude-for-legal repository) archives the folder and does not delete it. The move is:

```
matters/<slug>/ → matters/_archived/<slug>/
```

Two things happen beforehand: Claude verifies that `matters/<slug>/` is present, and it adds a "Closed" entry, dated today, to that matter's `history.md`. Should the finished matter also be the active one, `Active matter:` changes to `none — practice-level context only`. The matter-workspace skill defines these steps under its `close` subcommand, invoked as `/ai-governance-legal:matter-workspace close <slug>`, where the slug is the matter's folder name.